**My user approved a custom tool call. Is sending "allow" all that's needed?**

*Claude Managed Agents, Python SDK. The call came in with `evaluated_permission` set to `ask`.*

Approval is the first of two events. In Claude Managed Agents (beta), send the `user.tool_confirmation`, then run the tool yourself and send a `user.custom_tool_result`. Here `event` is the `agent.custom_tool_use` event, and `approved_by_user` and `call_tool` are your own functions:

```python
approved = approved_by_user(event.name, event.input)
client.beta.sessions.events.send(
    session.id,
    events=[
        {
            "type": "user.tool_confirmation",
            "tool_use_id": event.id,
            "result": "allow" if approved else "deny",
        },
    ],
)
if approved:
    client.beta.sessions.events.send(
        session.id,
        events=[
            {
                "type": "user.custom_tool_result",
                "custom_tool_use_id": event.id,
                "content": [
                    {"type": "text", "text": call_tool(event.name, event.input)}
                ],
            },
        ],
    )
```

When the call is denied, don't run the tool and don't send a result, because the server answers the call itself.